Halima, a junior developer at a hotel group, has her function's output ready and is stuck on who "says" it. The guest did not type it and Claude did not write it, so she is considering making up a new speaker for the chat history in her Python app, which calls Claude on Google Cloud's Vertex AI.

In Claude's tool use workflow, the output travels in a tool result block placed inside a message with the role "user". She appends that message to the history:

```python
messages.append({
    "role": "user",
    "content": [{
        "type": "tool_result",
        "tool_use_id": response.content[1].id,
        "content": result,
        "is_error": False
    }]
})
```

The message's `content` is a list holding the block. `response.content[1]` is the tool use block in which Claude requested the call, and `result` is the function's output as a string. The updated `messages` list goes out with her follow-up request.